**Worked example: quoting a housing that is 10 mm longer than an earlier one**

An estimator using the `rfq-to-quote` skill in Anthropic's Claude for Manufacturing plugin has a customer drawing and describes the part as *"same as our PN-4402-A housing, 10 mm longer."* Step 7 of the skill builds an internal model used only to estimate manufacturing time. Because the line has a drawing and names a different part's model on file as the starting point, it is Path B. Had it been a new revision of a part the plant already made, it would be C2, built from the drawing.

Claude runs `design-space-explore/reference/adapt-prior-model.md`, the mechanism that the `design-space-explore` skill uses for its variants.

1. The user opens the PN-4402-A model in Fusion, the CAD tool. Claude reads its name, reference, version, parameters, bodies, sketches and unsaved changes, all read-only.
2. Each difference from the drawing is listed as *parameter: prior value → drawing value, view and zone*.
3. Claude saves a new document named `<inquiry>_L<line>_<part>_R<rev>` and confirms it is active before writing anything.
4. An integrity check shows that the copy lists exactly what the prior model held. Claude applies the parameters, verifies the regeneration, reads back and repeats the check.
5. Claude confirms that the version of PN-4402-A did not move.
6. Stock, datums, setups and operations, questions and cost-down ideas follow exactly as in C2.

Every feature and tolerance on the estimate comes from the customer's drawing and cites a view and zone. The old part's drawing contributes nothing.

The estimate carries `origin: adapted_from_prior`, with `base_model_ref` holding the prior model and its version and `document_ref` holding the new document. PN-4402-A itself is never overwritten, edited in place or saved. A request to "just update the old model" gets a one-line refusal and a save as new.